A translation agency's three-month pilot has ended, and the contractor is writing a wind-down checklist for everything that the glossary assistant created. One instruction, "remove it", turns out not to fit every item, because in Claude Managed Agents (beta) the removal method under `client.beta.*` (Python and TypeScript) depends on the resource type.

| Removal method | Resources |
| --- | --- |
| `archive` only | agents, session threads, deployments |
| `delete` only | session resources, individual memories |
| both | environments, sessions, vaults, credentials, memory stores |
| neither, only `redact` | memory versions |

So the checklist calls `agents.archive` for the agent, `memory_stores.memories.delete` for a single glossary note, and chooses between `delete` and `archive` for each session. The agent step deserves a sign-off from the agency: archiving an agent is permanent, the agent becomes read-only, new sessions cannot reference it, and there is no unarchive.